**Lab exercise: observing extended thinking on Claude Opus 4.5 through Amazon Bedrock (`bedrock-runtime`)**

This lab has three short trials. Each uses extended thinking, a deprecated mode in which `budget_tokens` sets a thinking budget, and a conversation that includes at least one tool.

**Trial A: turn on interleaving.** Interleaving is thinking between tool calls. On `bedrock-runtime`, request it by adding the beta to the `anthropic_beta` array in the request body:

```json
{
  "anthropic_beta": ["interleaved-thinking-2025-05-14"]
}
```

Merge that field into the body and run the tool loop. Claude Opus 4.5 interleaves with this beta, as do Claude Haiku 4.5, Claude Sonnet 4.5, Claude Opus 4.1, Claude Opus 4 and Claude Sonnet 4. Claude Sonnet 4.6 does too, although that use is deprecated in favor of adaptive thinking. Repeating the trial with Claude Opus 4.6 shows no effect, since that model interleaves only under adaptive thinking.

**Trial B: compare use with the budget.** Set `budget_tokens` to 1,024, the lowest allowed value, keep `max_tokens` higher, and send one easy and one hard question. Thinking may finish short of the budget or run past it, because reaching the budget isn't enforced. The limit that does hold is `max_tokens`.

**Trial C: make thinking disappear.** Resend the tool conversation after deleting the thinking block that opens its final assistant turn. The API serves the request with thinking off instead of rejecting it. A prefilled response leads to the same result on models that accept prefill. Restore the block and remove any prefill, and Claude Opus 4.5 returns to its normal pattern of thinking at the start of each assistant turn.